**Code review: a credit-token retry from Claude Opus 5.5 to Claude Opus 4.8**

The change under review retries a request that Claude Opus 5.5 refused, and sends a credit token to redeem fallback credit. The first request had no `thinking` field. The retry also strips old thinking blocks from `messages`, and includes these fields:

```json
{
  "model": "claude-opus-4-8",
  "thinking": {"type": "adaptive"},
  "speed": "fast",
  "fallbacks": "default"
}
```

**`model`: fine.** Claude Opus 5.5 permits `claude-opus-5` and `claude-opus-4-8`. If the requested model later changes, note that Claude Opus 5.6 permits those two plus `claude-opus-5-5`, and Claude Opus 5 permits only `claude-opus-4-8`.

**`thinking`: breaks the match.** The intent is sound, because Claude Opus 4.8 runs without thinking when the field is missing. Adding it on the retry alone fails the token's match, though. Send `{"type": "adaptive"}` on the first request too.

**`speed`: conditional.** Delete `speed: "fast"` unless we have fast mode on Claude Opus 4.8.

**`fallbacks`: remove.** A retry that sends a credit token must drop this field.

**Stripped blocks: restore.** Earlier `thinking` and `redacted_thinking` blocks have to be sent unchanged with a token, and removing them fails the match.

**Per-message effort: keep for now.** Claude Opus 4.8 lacks per-message effort, yet with a token the effort message stays in. Add a handler: if the retry returns a 400 error for that message, resend with neither the message nor the token.

Beyond these, a redemption may alter only what the fields-that-must-match rules allow.